A PHP codebase may stream from Claude in two places, one through `$client->messages` and another through `->beta->messages`. Both need the final message built from their events, yet the Anthropic PHP SDK gives each its own way to create the `MessageAccumulator`. The non-beta stream pairs with `MessageAccumulator::forMessages()`, while the beta stream needs `MessageAccumulator::forBetaMessages()`.

```php
use Anthropic\Lib\Streaming\MessageAccumulator;

// $stream was opened through ->beta->messages
$accumulator = MessageAccumulator::forBetaMessages();
foreach ($stream as $event) {
    $accumulator->accumulate($event);
}
```